Priya coordinates warehouse shifts, and a developer on her team built her a filterable schedule page with Claude Code. Whenever she narrows it to one site, she copies the rows by hand into a spreadsheet. She would rather click something and get the file.

The schedule is a Claude Code artifact, an interactive web page that Claude Code publishes from a session to claude.ai. Artifacts run under a strict Content Security Policy that limits what a page can do, and saving files is handled through a capability. To let people save a file that the page generates, Claude declares the downloads capability for the artifact. The developer describes the need in the session, and Claude makes that declaration:

```text
Update the schedule artifact so people can save the filtered rows as a file.
```